**Keeping unreadable reasoning in the conversation history**

Amara develops a multi-turn story-plotting assistant on the Claude API. Her code stores each of Claude's replies and sends them back as history. When a reply contains reasoning she can't read, her home-made cleanup step deletes that part, on the assumption that it is empty filler.

That part has content. Her app uses extended thinking, in which Claude reasons in a thinking block before giving its answer in a text block. When internal safety systems flag Claude's thinking process, a redacted thinking block arrives in place of readable reasoning. The redacted block contains the actual thinking in encrypted form.

Because the reasoning is preserved, a developer can pass the complete message back to Claude in future conversations without losing context. Amara should remove her cleanup step, store the assistant message whole with the redacted block included, and send it back that way.